# Choosing between compaction, tool-result clearing and memory in the Claude API

A long-running agent on the Claude API has three first-party tools for managing context. Each works on a different thing and costs something different, so the choice starts with what is going wrong.

**The whole conversation keeps growing.** Use compaction. It operates on everything in the current context window and replaces it with a summary, so it addresses in-session growth of every kind. The cost is fidelity: verbatim detail is compressed, and obscure specifics may not survive.

**Tool output takes up the space.** Use tool-result clearing. It acts only on tool results in the current window, dropping old ones while keeping the record that each call happened. A cleared result is gone from context, and the agent has to fetch it again if it is needed later.

**Work is lost between sessions.** Use the memory tool (`memory_20250818`). The agent writes notes to external storage that lasts across context windows. Every read and write adds a tool call, and the stored notes are only as good as the agent's choice of what to save. Memory does not slow context growth within a session.

| Problem | Primitive | Price |
|---|---|---|
| In-session growth of any kind | Compaction | Detail reduced to a summary |
| Tool-result bloat | Clearing | Re-fetching old results |
| Cross-session persistence | Memory | Tool-call overhead; depends on what was saved |

These options are not exclusive. Clearing and compaction manage what is inside the window, while memory moves information out of it, so all three can be layered. An agent needs only the ones that match the problems its workload actually hits. The Claude Cookbook example of March 20, 2026 that combined all three passed the betas `context-management-2025-06-27` and `compact-2026-01-12`.